# When Claude Mythos arrives on a cloud partner

The approval email came on Monday. By Tuesday, Lucía, a cloud administrator at an energy company, is wondering why her vulnerability researchers can't yet use Claude Mythos through their cloud provider.

A short wait is expected. Every tier of the Cyber Verification Program (CVP), Anthropic's program for verified security professionals, includes Claude Mythos models such as Claude Mythos 5.1 and Claude Mythos 5.2. On cloud partners, though, access to Mythos starts about five business days after CVP approval.

If her company has a committed contract with Anthropic, two steps fall to Lucía:

1. Complete the short form that the Anthropic account team sends.
2. Accept the private offer in the cloud marketplace.

Anthropic provisions Mythos once both steps are done, so finishing only the form leaves her researchers waiting.